**The usage report shows no end customers at all**

A report with a single unattributed row doesn't prove your IDs never arrived, because the beta Usage and Cost Analytics API might leave your user profiles out. Verify another way: test each code path with a malformed and a real ID, or ask your account team. Even in a full report, on the Claude API or Anthropic-managed Claude Models on Google Cloud, that row also includes usage that isn't a request, such as code execution container time. Adding `product` grouping and skipping `null` products filters that from the row whose `user_profile_id` is `null`.